`bucket_key_enabled = true` appears in the default encryption rule of a customer-held Amazon S3 bucket for Enterprise Frontier Safeguards (EFS), next to the algorithm and the KMS key that the Terraform file creates:

```hcl
rule {
  bucket_key_enabled = true
  apply_server_side_encryption_by_default {
    sse_algorithm     = "aws:kms"
    kms_master_key_id = aws_kms_key.retention.arn
  }
}
```

The same file sets versioning to `Enabled`, object ownership to `BucketOwnerEnforced`, and all four public access block settings to `true`. Its bucket policy adds `RequireTls`, which denies `s3:*` whenever `aws:SecureTransport` is `false`.